**Allow rules that also match inserted options**

Some Claude Code permission rules for Bash match more than they appear to. When the wildcard comes before the subcommand, options placed in front of that subcommand fit the pattern too. To bring this to the user's attention, version 2.1.246 (August 25, 2026) began showing a startup warning whenever a Bash allow rule had a wildcard in that spot. A rule such as `Bash(git * main)` is the kind that triggers it.